A buyer for an agricultural equipment plant asked for prices at three order quantities. One castings supplier priced only the two smaller ones, and he worries that the missing price will drop out of view once the bids are lined up.

Each order quantity that a quote package asks suppliers to price is called a break, or quantity break. The supplier-quote-request skill in the Claude for Manufacturing plugin tells Claude, when it reads a bid into a supplier bid record at step 11, to keep any break that the package asked for and the supplier did not price. That break stays on the record with null values.

The skill's reason is that an unpriced break "is the gap a buyer most needs to see." The castings supplier's record therefore still carries all three breaks, with the largest one empty.